**Q: Does the key dates part of `/matter-intake` only track the deadline to answer the complaint?**

No, it covers four kinds of date. The key dates step of `/matter-intake`, a skill in the litigation-legal plugin of the anthropics/claude-for-legal repository, starts with the response deadline, which may be for an answer, an objection or an opposition. It also collects the next hearing or conference, the statute of limitations cutoff if one is applicable, and any regulatory deadlines. Key dates is step 9 of the ten-step intake, and the results go into a list under the Key dates heading of the matter's `matter.md` file.